What was proposed and what actually ran differ whenever an owner edits a payroll at the last step, so the books should reflect the submitted amounts. After submission, Claude records gross wages, employer taxes and job-allocated labor as a journal entry. A ledger may be connected yet lack any way to write journals; in that case Claude notes it in a single line and passes the balanced entry to the bookkeeper or owner, a complete outcome. Anthropic's payroll-prep skill, in the small-business plugin, sets out this procedure.